**Recording, camera control and remote control events in the Zoom Video SDK**

An incoming remote control request in a Windows Zoom Video SDK app comes with an `IZoomVideoSDKRemoteControlRequestHandler*`, delivered by `onRemoteControlRequestReceived`. A camera control request brings an `IZoomVideoSDKCameraControlRequestHandler*` via `onCameraControlRequestReceived`, and a change in cloud recording status brings an `IZoomVideoSDKRecordingConsentHandler*` via `onCloudRecordingStatus`. Outcomes are reported by other `IZoomVideoSDKDelegate` methods: a user's recording consent, the result of a camera request, remote control status, and the remote control service install result.

```cpp
void onUserRecordingConsent(IZoomVideoSDKUser* user) override {}
void onCameraControlRequestResult(IZoomVideoSDKUser* user, bool isApproved) override {}
void onRemoteControlStatus(IZoomVideoSDKUser* user,
                           IZoomVideoSDKShareAction* shareAction,
                           ZoomVideoSDKRemoteControlStatus status) override {}
void onRemoteControlServiceInstallResult(bool bSuccess) override {}
```